Who should decide when an agent thinks and how much thinking a request gets? If the answer is Claude rather than the application code, the Claude API has a model parameter for that purpose. The request carries a `thinking` object whose `type` is `"adaptive"`, provided the selected model supports it:

```
thinking: {type: "adaptive"}
```

The feature that this line enables is called adaptive thinking.